Sometimes one person in a Claude Enterprise organization on usage-based billing needs a different monthly amount than the rest of their group, such as a highly engaged member who needs more headroom. A limit set for that single member overrides whatever group spend limit would otherwise cover them. The control that does this is the individual spend limit, and it affects only the member it is set for.